**One company, a PHP storefront and a Go worker**

A furniture retailer calls Claude Opus 5.6 from two codebases: a PHP storefront that writes product descriptions and a Go worker that runs batch jobs. An engineer wants both to control how much the model thinks and how long its output can be, but searching either SDK for the API's snake_case names, `output_config.effort` and `max_tokens`, leads nowhere useful.

The Claude SDKs spell these two settings according to language:

| SDK | Effort | Output limit |
| --- | --- | --- |
| Java, PHP | `outputConfig.effort` | `maxTokens` |
| C#, Go | `OutputConfig.Effort` | `MaxTokens` |

The PHP storefront therefore uses `outputConfig.effort` and `maxTokens`, while the Go worker uses `OutputConfig.Effort` and `MaxTokens`. Effort is the main control over Claude Opus 5.6's thinking and defaults to `medium`. The output limit also counts thinking, even when that thinking isn't returned.